**Q: New to Claude Code and I love tinkering! Can I show my own info under the prompt and change the little messages that appear while Claude is working?**

You can, using three settings. `statusLine` runs a command of your own to render a status line below the prompt. The spinner, which shows while Claude works, has two customizable parts: `spinnerTipsOverride` adds your own tips to the rotation or replaces the built-in tips, and `spinnerVerbs` adds to or replaces the verbs displayed while a turn runs.

All three keys are accepted in any Claude Code settings file. Use `~/.claude/settings.json` for user settings, `.claude/settings.json` for the project, or `.claude/settings.local.json` for local settings; organizations can also set them in managed settings.